# Questions and answers: per-turn reminders in the Claude API

These answers concern models with preserved thinking (Claude Fable 5.2, Claude Mythos 5.2, Claude Fable 5.1, Claude Mythos 5.1, Opus 5.5+, Sonnet 5.5+, Claude Haiku 5.5), where changing an already-sent message invalidates the `thinking` blocks after it. A turn-scoped message is a `role: "system"` message with `"clear_at": "next_user_message"`, available under the beta `mid-conversation-system-clear-at-2026-08-21`.

**Does the reminder last until the human replies?**
Not necessarily. A user message made up solely of `tool_result` blocks qualifies as the next user message. In an agent loop, returning the next tool's output clears the reminder.

**Can it contain an image or a document?**
No. A turn-scoped message is limited to `text` content.

**It is the last message in my request. Can the prompt-cache breakpoint go on it?**
A `cache_control` marker is not accepted on a turn-scoped message. Mark the preceding user turn instead.

**What if the beta is not enabled?**
Place the reminder in the user message that returns tool output, as a `text` block following the `tool_result` blocks. Copies from earlier turns stay where they are, which keeps thinking valid.

**Which copy applies when several text reminders are in the history?**
The preserved-thinking models listed above act on the newest one, so there is no reason to delete the older copies.

**Can my loop attach a reminder to each tool result?**
On Sonnet 5.5, avoid that. A reminder should not follow every tool result on that model in any form, whether it is a `clear_at` system message or a trailing `text` block.